**Need to patch a repo I've never cloned. Don't want its toolchain on my laptop. Can Claude Code do it?**

Yes, with a Claude Code cloud session, which runs on cloud infrastructure and not on your computer. It takes care of environment setup for you: Claude Code creates an isolated virtual machine, clones the GitHub repository into it, and runs any setup commands defined in the repository's configuration. You can start a task on any GitHub repository you have access to, with no local clone and no development environment of your own. Launch it from Claude Desktop, Claude Code on the web at claude.ai/code, Claude Mobile, or your terminal:

```
claude --cloud
```